A property-management company runs several tenant-facing assistants, and a developer is writing a thin HTTP wrapper to manage their saved setups. She sketches the usual create, read, update and remove functions, then cannot find a route for the last one. In Claude Managed Agents (beta), those saved setups are agents, and the API gives them six endpoints:

- `GET /v1/agents` (ListAgents)
- `POST /v1/agents` (CreateAgent)
- `GET /v1/agents/{agent_id}` (GetAgent)
- `POST /v1/agents/{agent_id}` (UpdateAgent)
- `POST /v1/agents/{agent_id}/archive` (ArchiveAgent)
- `GET /v1/agents/{agent_id}/versions` (ListAgentVersions)

No delete endpoint exists for agents. The closest operation is archive, which is permanent: the agent becomes read-only, existing sessions continue, new sessions cannot reference it, and there is no unarchive. Her wrapper also sends `anthropic-beta: managed-agents-2026-04-01` on each request.